**Syntax for a one-off API key in PHP, Ruby, and TypeScript?**

*Three codebases, all moving to Claude API `2026-10-21`. I just need the lines.*

All three set the `Authorization` header on the request to `Bearer ` followed by the other key, because that's where these SDKs now send the client's key.

PHP, in the request's `extraHeaders`:

```php
'extraHeaders' => ['Authorization' => "Bearer {$otherKey}"]
```

Ruby, with the lowercase name `"authorization"` and not `"x-api-key"`:

```ruby
extra_headers: {"authorization" => "Bearer #{other_key}"}
```

TypeScript, in the request's options:

```typescript
headers: { Authorization: `Bearer ${otherKey}` }
```

In PHP and TypeScript, putting the other key in `X-Api-Key` leaves the client's key in place, and the request carries both.